Every month Kwame, the bookkeeper for a small film production company, follows a sticky note that reads "Claude admin, then History." Today the layout looks different, and he has scanned the menu twice without finding anything with that exact name.

The page has a new place and a longer name. In the new Organization settings menu on Claude Team and Enterprise plans, the History page is now called Billing history, and it sits in the Spend section next to Billing and Usage. Kwame selects Spend to show its pages, then chooses Billing history, and updates his sticky note. If he had saved a link to the page, that link is unchanged.

This applies only if an organization has a History page. An organization without one should not expect to see Billing history under Spend.